**Four attributes that describe why a telemetry destination is disabled**

Four read-only nested attributes describe the disabling of an OpenTelemetry destination (an OTLP/HTTP endpoint for workspace spans) managed by the Anthropic Terraform provider:

- `caller`
- `invalid_address`
- `redirect`
- `sustained_failure`

They sit together under `state.disabled.reason` on the `anthropic_beta_telemetry_destination` resource. That parent attribute exists to show whether a caller or the API disabled the destination and, in the API's case, the reason. None of the four can be set in a configuration. The provider is beta pre-release software, and breaking changes may require configuration updates.